**After we reach 0.20.0 of self-hosted Claude Managed Agents, I can remove `earlierNames` from the server values file, right? I set it to `false` on our Kubernetes cluster because we want the new names.**

No, leave it in: keep `earlierNames` for later upgrades. Check the value too, because it describes your server's Deployment and isn't a preference. Use `true` if the Deployment is named `cma-onprem` and `false` if it's named `cma-server`. This prints the name:

```bash
server=$(kubectl -n cma-server get deployment -l anthropic.com/role=server -o jsonpath='{.items[*].metadata.name}')
echo "$server"
```

If you see `cma-onprem`, change the setting to `true`, and use the earlier object names when you run commands. `helm upgrade` requires the setting when you upgrade from 0.15.0 or earlier.